One helper in a beekeeping supplier's seasonal-guide writer keeps researching tropical hives, which the shop's customers don't keep. The developer has that helper's thread object in a Python script and wants to stop it while the other helpers continue.

With Claude Managed Agents (beta), each agent of a multiagent session has a session thread, and stopping one goes through the session's events API. In the Python SDK, the first argument is the session ID, and the thread ID goes inside the event:

```python
client.beta.sessions.events.send(
    session.id,
    events=[{"type": "user.interrupt", "session_thread_id": thread.id}],
)
```

Here `thread` can be an entry from `client.beta.sessions.threads.list(session.id)`. Dropping `session_thread_id` would interrupt every non-archived thread, the primary one too. If the named thread has already terminated, the request returns a 400 error, and in a session with dynamic workflows, naming a workflow run's thread stops nothing.